The host apiv2.atlas-reanalytics.com is the address reached by the connector in a Claude marketplace plugin for Spanish real estate insights. That connector ships alongside two skills, named get-started and fragua-data-spain-governance. One connector and two skills together make up what is listed as included in the Fragua Data Spain plugin, whose name the connector shares.